**Briefing: Claude Opus 5.5 becomes the default model**

*What changed.* Anthropic's article "Using Claude Opus 5.5 as your daily driver for knowledge work," dated November 12, 2026, announced that Claude Opus 5.5 was now the default model in Claude on Pro, Max, Ultra, and Team plans.

*The recommendation.* Anthropic recommended Opus 5.5 as the "daily driver" for knowledge work. The term means the model a person leaves selected when working with Claude on research, analysis, and writing or producing memos, reports, spreadsheets, and decks. The article addressed users and teams who had been running Sonnet for daily work and saving Opus for heavy analysis or complex projects. It said that arrangement was worth reconsidering, since a more capable model can finish a task by doing less work, and this can offset much of its higher price per token.

*Claims about instructions and writing.* According to Anthropic, Opus 5.5 follows instructions precisely and stays in scope. It leads with the most important information, uses less jargon than earlier models, and keeps to the writing rules it is given. On longer tasks it states plainly what it did, what it found, and what it needs from the user. Work written this way is easier to check, and Anthropic counts that as both a safety benefit and a practical one.

*Claims about vision.* Anthropic calls Opus 5.5 its best Opus model for vision, saying that it reads dense documents, charts, screenshots, and diagrams accurately. Effort is a setting in which higher levels think longer and cost more. Anthropic reported that Opus 5.5 at its lowest effort setting read values off dense charts more accurately than Claude Opus 5 did at its highest.